**How do I reliably get the answer text out of a Claude Opus 5.6 response?**

*New to the API. A tutorial told me to grab the first item in the content list. I also stream in one place and print from the first block there. Fine for `claude-opus-5-6`?*

Neither pattern is safe. Claude Opus 5.6 has thinking on for all requests, so the first content block may be a `thinking` block instead of the answer. Position-based access like `content[0].text` breaks, and a stream handler that assumes block one is text breaks for the same reason.

Each block carries a `type`, and that is what to select on. With the Python SDK:

```python
for block in response.content:
    if block.type == "text":
        print(block.text)
```

Apply the same rule to your streaming code by checking each block's type before treating it as text.